Hand-written interfaces for Claude API requests and replies are not needed in TypeScript, because the Anthropic TypeScript SDK defines every request parameter and response field, with docstrings that most modern editors display on hover. Annotate the object holding `model`, `max_tokens` and `messages` with `Anthropic.MessageCreateParams`. For the value that `client.messages.create()` produces, the annotation is `Anthropic.Message`.

```typescript
const client = new Anthropic();

const request: Anthropic.MessageCreateParams = {
  model: "claude-opus-5-6",
  max_tokens: 1024,
  messages: [{ role: "user", content: "Define the word 'estuary'." }]
};
const reply: Anthropic.Message = await client.messages.create(request);
console.log(reply.content);
```